Organic Google Search performance for a site, measured in clicks, impressions, click-through rate (CTR) or average position, is what the `google-search-console` skill analyzes. Website or app analytics from Google Analytics 4 (GA4), such as sessions, users, new users, engagement and conversions/key events, are the job of a second skill, `google-analytics-4`. Both are included in Windsor.ai for Shopping Feeds, a Claude marketplace plugin.